**Q: We're on the Claude Team plan. I heard usage numbers are an Enterprise-only thing. True?**

That's mistaken. Claude provides usage analytics for both Team and Enterprise plans, so your Team plan is included. The feature is documented in a Help Center article named "Usage analytics for Team and Enterprise plans," which Claude Academy lists among the admin references on its "Set up and govern Claude" page. If you also see "Enterprise billing" and "Access audit logs" in that list, note that those are separate articles on separate topics. For usage, go to the analytics article.